**Buffered and eager delivery of tool input in the Claude API**

When a streamed Claude API response contains a tool call, the input arrives as JSON fragments carried in `input_json_delta` events. Two delivery modes exist for user-defined tools.

*Buffered delivery* is the default. The API holds each input parameter, validates it, and only then emits deltas for it. With an input as small as `{"location": "Paris"}` nobody notices. A parameter containing a document, a code block or a file body behaves differently: no part of it appears until all of it has been generated, and a 20K-token parameter leaves the stream silent for multiple minutes.

*Eager delivery* is chosen per tool with `eager_input_streaming`, a field that sits at the top level of the definition beside `name`, `description` and `input_schema`:

```json
{
  "name": "write_file",
  "description": "Write text to a file",
  "eager_input_streaming": true,
  "input_schema": {
    "type": "object",
    "properties": {
      "path": {"type": "string"},
      "contents": {"type": "string", "description": "Full file contents"}
    },
    "required": ["path", "contents"]
  }
}
```

For this tool the buffer is off. The first fragment of `contents` comes immediately, later ones follow as Claude generates them, and the fragments are longer.

Both modes produce one event sequence: `content_block_start`, some number of `input_json_delta` events, then `content_block_stop`. Eager delivery alters two things only. The timing changes, and the validation guarantee goes away, because the API no longer checks the parameter before sending it. The client therefore has to cope with invalid JSON and should validate the parsed input against the tool's schema before running the tool. One exception applies on Claude Opus 5.6 and Claude Sonnet 5.6, where a tool that also sets `strict: true` is still checked.